When the Owner of a Claude organization isn't also the Slack workspace admin, bringing Claude into Slack takes some scheduling. App approval can be slow, so the install request should go to the admin well ahead. The two then pick a time when both are online, because the window is only 15 minutes from the moment of issue. That limit belongs to the single-use pairing code that `@Claude connect` returns during Claude Tag setup on Team and Enterprise plans.